The compliance-certification gate in gap-surfacer, the skill that tracks policy gaps in the regulatory-legal plugin of Anthropic's claude-for-legal repository, takes effect when the user's configured Role is Non-lawyer. It tells Claude to ask, "Have you reviewed this with an attorney?" Its rule reads: "Do not mark a gap closed or produce a compliance certification past this gate without an explicit yes." Status reports and tracking views are exempt and do not require the gate.